# Reversible and irreversible steps when adopting self-hosted Claude Managed Agents 0.20.0

Most preparation for release 0.20.0 can be redone. A few actions have lasting effects and need a decision before the maintenance window.

**Dynamic workflows.** Release 0.20.0 turned this feature on by default. Once a single workflow run has happened, the only route back to the old release is restoring a backup, and everything written after that backup is lost. The first run may not be one that an operator planned, because 0.20.0 allowed an agent whose `multiagent` type is `multiagent_20261001` to begin a run unprompted, and one run can start up to 1,000 agents. Setting `workflows.enabled` to `false` keeps the option to roll back without that loss until you are certain that 0.20.0 is staying. Operators who leave workflows on should limit what a run spends.

**Skills in a bucket.** The `skills.store` setting keeps skills in a bucket. After servers have run with it, releases 0.18.0 and earlier no longer start on that database. Adopt it only once you have committed to 0.20.0.

**Ended sessions.** A deployment that reaches its database through PgBouncer, a connection pooler, in transaction mode can have sessions end permanently. Azure's built-in PgBouncer counts. The remedy is to change how the servers connect, and it has to happen before the upgrade.

**Exposed and leftover secrets.** Installing a new release does not replace secrets that earlier releases could have exposed, so work out which ones need replacing. Vaults and credentials archived before 0.20.0 are a second case: their secrets can stay in the database or secret manager. Delete those items, either before or after the upgrade.